A ski resort's operations manager wants an interactive page of overnight temperatures, most of which are below freezing. He asks what needs care so that the vertical axis suits such numbers.

The graphing skill in the claude-tag-data-viz plugin (GitHub repository anthropics/claude-tag-plugins) builds interactive HTML with the Recharts library. It warns that Recharts y domains, the range that the vertical axis covers, default to starting at zero. The fix is to pass an explicit `domain` on the YAxis whenever the data is negative or log scaled. The skill's example component, where `e` is `React.createElement` and `R` is `window.Recharts`, creates the axis with no props:

```javascript
e(R.XAxis, { dataKey: "x" }), e(R.YAxis, null),
```

For his temperatures, that `null` gives way to props that set `domain`.